To keep an AI assistant from answering confirmation prompts by itself, those prompts can be rendered in the user's own UI, provided the client supports MCP elicitation. The prompts in question guard destructive actions on content: typing DELETE is required before a delete, and explicit confirmation is requested before a publish or unpublish. These gates are described in the Claude marketplace listing for the Agility CMS MCP server.